**Giving one whole Slack workspace extra access in Claude Tag**

When every channel in a single Slack workspace should get the same access, an Owner or a Claude Tag admin attaches a bundle at the workspace level. The workspace must already be paired. At `claude.ai/admin-settings/claude-tag`, the admin can open that workspace's page from the **Channels** tab and choose **Add > Bundle** under **Claude's access**. The alternative is the bundle's own page, where flipping the workspace's switch under **Where it applies** and selecting **Save changes** does the same job. Paired workspaces all show up in that list while the bundle's **Slack** switch is off.